**`managed-agents/copilot-kit-ag-ui`**

`managed-agents/copilot-kit-ag-ui` in the `anthropics/claude-quickstarts` GitHub repository is a personal finance assistant that runs in a CopilotKit chat. It uses the AG-UI adapter for Claude Managed Agents (beta), which maps each chat thread to a managed session and streams replies token by token. The application also defines custom tools, and these render interactive charts inline in the conversation.